**Decision guide: choosing among connectors in Claude for Financial Advisors**

A connector in Anthropic's Claude for Financial Advisors suite gives Claude access to a provider's information, so the right choice follows from the question that the advisor needs answered. This guide covers three of the connectors introduced with the suite and the set that existed beforehand.

**If the question concerns the state of the book,** look at SS&C Black Diamond. It brings portfolio, performance, holdings and rebalancing data into Claude. Advisors can use it to review their book, spot clients who are out of tolerance and surface tax loss harvesting opportunities. Client reports, tasks and rebalance sessions can also be generated, with the advisor's approval.

**If the question concerns a client's estate or taxes,** consider Wealth.com. Claude receives a structured view of each client's estate and tax picture, with trust and will summaries, tax return insights and the full balance sheet. Planning can then begin from an organized summary of available information instead of documents scattered over multiple systems.

**If the question concerns how to build or allocate a portfolio,** Vanguard is one option. Its connector supplies information on Vanguard's model portfolios and advisor investment solutions, letting advisors draw on the firm's research, portfolio construction and asset allocation expertise when they make decisions for clients.

**If the tool you need is not among the new connectors,** check those that Claude already offered. The new ones joined connectors including Microsoft 365, Salesforce, DocuSign, Box, S&P Global and Morningstar, and Anthropic notes that there are more.

Tax appears in two of these branches in different forms. SS&C Black Diamond helps surface tax loss harvesting opportunities from portfolio data, whereas Wealth.com contributes insights from tax returns.